The directory where you launch Claude Code determines how relative paths in an MCP server definition are interpreted, and the folder holding `.mcp.json` does not. A relative path in `command` or `args` written with that folder in mind can therefore miss its target and keep the server from starting. This is a frequent reason for a server to be listed as failed when you run `/mcp`.